**Finding workspace setting changes in the compliance feed**

Turning a workspace's Anthropic human review setting on or off produces one event type in either direction in Claude's compliance activity feed at `GET /v1/compliance/activities`: `platform_workspace_anthropic_human_review_updated`. Disabling the zero data retention override for a workspace is logged as `platform_workspace_inference_data_retention_disabled`. A workspace coming into existence is recorded as `platform_workspace_created`, and archiving one is recorded as `platform_workspace_archived`.